`CLAUDE.md`, the contributor guide of the anthropic-sdk-python repository, has a docstring rule headed "Link, don't name a file." When a docstring sends users elsewhere for more information, it points them at a docs page or at a file's GitHub URL. It does not point at a bare repository file name; the guide gives `tools.md` as its example of such a name.